**SDK thread helper: one replay, no stream retry**

The SDK thread helper runs message threads (Claude API beta) on your behalf, and it reacts to `thread_not_found` by sending a single create request that replays the conversation. It omits the `cache_control` breakpoints of earlier turns from that request. It may, however, include a response that stopped with `schema_enforcement_failed`, which a replay is supposed to leave out, so check for that case first. A dropped stream is handled differently: the helper does not resend a continue request whose stream broke off.